A homepage hostname change on a live Sign in with Claude OAuth app (beta) limits sign-in to test users until Anthropic approves it. Adding, removing, or altering the hostname all count, and so does an edit as small as `www.` or another subdomain. Changing it back doesn't lift the limit. The same restriction to test users applies when the hostname contains or imitates `claude` or `anthropic`.